The BoldTrail plugin for Claude can find Smart Campaigns in a user's BoldTrail account and assign one to a contact. It can also work with ponds, which are BoldTrail's shared lead pools, and with offices and office members. The offices and records it recognizes are only those associated with the user's BoldTrail account and role.